`osascript`, the command that a Claude Code `Notification` hook can use on macOS, routes notifications through the built-in Script Editor app. If Script Editor has no notification permission, the command fails silently, and macOS won't prompt you to grant it. Run this once in Terminal so that Script Editor appears in your notification settings:

```bash
osascript -e 'display notification "test"'
```

Nothing appears yet. Open System Settings > Notifications, find Script Editor, and turn on Allow Notifications. Repeat the command to confirm the test notification appears.